A developer at an investment research shop has a local folder holding the team's discounted cash flow (DCF) method as instructions and scripts. He wants requests to refer to it by an identifier instead of resending the material each time.

Uploading the folder as a custom Agent Skill through the Claude Skills API does this. A Skill is a directory with a top-level `SKILL.md` file and any supporting files. In the Python SDK, `files_from_dir()` collects the directory, `client.skills.create()` uploads it, and the returned `id` is the value for `skill_id`:

```python
from anthropic.lib import files_from_dir

client = anthropic.Anthropic()

dcf_skill = client.skills.create(
    files=files_from_dir("/path/to/dcf_skill"),
)

container = {
    "skills": [{"type": "custom", "skill_id": dcf_skill.id, "version": "latest"}]
}
```

That `container` value goes into Messages requests that also list the code execution tool.